An architecture firm's IT developer is writing a quarterly cleanup job that wipes the one-off Claude budgets given to individual staff. Before running it, he wants to know what cap each person ends up with afterward.

In the Spend Limits API for Claude Enterprise organizations, those one-off budgets are per-user overrides, removed with `DELETE /v1/organizations/spend_limits/{spend_limit_id}`. Once an override is deleted, the member falls back to whatever they inherit from the hierarchy: their group, seat-tier, or organization default. If none of those levels has a default, the member is unlimited.

So the job can leave someone uncapped. Check that a default exists before deleting, and confirm the result with `GET /v1/organizations/spend_limits/effective`, where a `null` value for `amount` means unlimited. The Enterprise Admin API key needs `write:spend_limits` to delete and `read:spend_limits` to read.